After copying an event loop into a greenhouse-control dashboard, a developer finds that the compiler knows neither `approve` nor `run_custom_tool`, and he hunts for the crate that exports them.

No import supplies them. In the Anthropic Rust SDK's loop pattern for streaming Claude Managed Agents session events over SSE (a beta API), the developer writes both functions. Each takes the tool's name and its input as a `serde_json::Value`, so the project needs `cargo add serde_json`. The loop uses the result of `approve` as a `bool` and the result of `run_custom_tool` as a `String`:

```rust
fn approve(name: &str, input: &serde_json::Value) -> bool {
    todo!("ask a person or apply your own rule")
}

fn run_custom_tool(name: &str, input: &serde_json::Value) -> String {
    todo!("run the named custom tool and return its output")
}
```

`approve` decides on a tool call that paused for approval. It should deny when nobody is watching the run and never allow every paused call.